Changing which events a Zoom webhook subscription covers takes a `PATCH` request whose body contains an `events` array:

```bash
PATCH /webhooks/options
```

```json
{
  "events": [
    "meeting.started",
    "meeting.ended",
    "recording.completed",
    "user.created"
  ]
}
```

Reading the current endpoint URL and events takes a `GET` on that same path, and creating a subscription takes a `POST` with `notification_endpoint_url` and `events` in the body. These three operations on `/webhooks/options` belong to the Webhook Subscriptions API, as documented in the partner-built Zoom plugin's subscriptions reference in Anthropic's knowledge-work-plugins repository.